**I'm on a tight hobby budget and looking at Claude Haiku 5.5. Does the low price mean a tiny context window?**

No. Claude Haiku 5.5 has a 1M-token context window and can output up to 128K tokens on the synchronous Messages API, the same limits as the much pricier Claude Mythos 5.1. Pricing starts from $0.10 per million input tokens and $0.50 per million output tokens; note the word "from," as these are starting rates. Claude Haiku 5.5 supports adaptive thinking, in which the model decides how much to think, and its effort parameter defaults to `medium` on the Claude API. Its reliable knowledge cutoff is June 2026.